At six in the evening, a product manager has promises scattered across email, meeting notes, chat and tickets, and she worries about which follow-ups she'll forget by morning. Sejal Parikh, Staff Product Manager at HubSpot, handles this with a Claude skill, a reusable setup for a repeatable task. In Anthropic's Q&A with HubSpot leaders on Claude Cowork, Parikh said, "The skill I'd never give up is my daily reflection." It pulls from six tools: Gmail, Calendar, Fellow, Slack, Google Docs and Linear. From those it delivers a short end-of-day recap, with the top follow-ups already drafted in Parikh's voice. Parikh offered it in answer to Anthropic's question about advice for teams getting started with Cowork.